**Q: Claude Tag Slack workspace list: what's in it, and in what order?**

The List Slack Workspaces endpoint, one of the Claude API's beta organization endpoints for Claude Tag, returns the Slack workspaces that your organization owns and that have been set up.

```
GET /v1/organizations/claude_tag/slack_workspaces
```

Results come back newest first, sorted by `created_at`, so the workspace with the most recent `created_at` value appears at the top. Two conditions decide what is included: the organization must own the workspace, and the workspace must be set up.